A flower wholesaler is starting a Go purchasing assistant in which Claude proposes orders to growers. The owner's rule is that no order goes out until a buyer has clicked yes, and the developer must pick how to structure the back-and-forth with the Claude API.

The Go SDK offers two structures. The tool runner (`BetaToolRunner`, beta) handles the tool use loop automatically and is the recommended default. A manual loop, where the developer's own code executes each tool and sends the result back, is the choice in three cases: a tool call needs a person's approval first, the app needs custom logging, or execution is conditional. The buyer's click is the first case, so this new assistant gets a manual loop. A sibling feature that merely looks up stem prices has none of those needs and should use the tool runner.